During a planning meeting at a math-tutoring company, an engineer proposes a shortcut. If Anthropic supplies ready-made instructions for keeping the model's replies suitable for children, the team could adopt them and drop the moderation and monitoring work from the roadmap. The tutor runs on Anthropic's API, and its users are mostly twelve to fifteen.

What he describes is a child-safety system prompt, which Anthropic may provide to organizations serving minors. If it is provided, the company should implement it. Anthropic's guidelines position it as one part of a comprehensive suite of safety measures, however, and not as the sole safeguard. Technical measures of this kind are not infallible. The team should keep its own features on the roadmap, whether age verification, content moderation and filtering, monitoring and reporting, or guidance for students, and run the prompt together with them.